Port 443 over TCP covers nearly every outbound connection of the MCP tunnel stack in Claude Enterprise. It carries the tunnel client's traffic to the relay hostnames, the setup component's requests to `api.anthropic.com`, registry access to `us-docker.pkg.dev` or your own mirror, and cosign verification against `us-docker.pkg.dev` and `tuf-repo-cdn.sigstore.dev`. One connection is different: `mcp-proxy`, the stack's proxy, reaches your MCP servers at runtime using the port and protocol configured in your routes.